`strategic-brief.md`, the file that defines the `strategic-brief` slash command in the claude-cookbooks chief of staff agent (a Claude Agent SDK example from Anthropic), is written in Markdown. It opens with YAML frontmatter, a metadata block between `---` lines, that holds two fields: `name` and `description`. The prompt body follows, and its first line uses the `$ARGUMENTS` placeholder for the topic of the brief.

```markdown
---
name: strategic-brief
description: Generate a comprehensive strategic brief by coordinating analysis from both financial and talent perspectives
---

Create a strategic brief on: $ARGUMENTS
```